**QuickNode monitoring and billing tools**

The QuickNode connector for Claude offers five tools for monitoring and billing on blockchain infrastructure. They match the claim in its Claude marketplace listing that users can monitor logs and usage and handle billing visibility from natural language. The tools are:

```
list-endpoint-logs
get-endpoint-log-details
get-endpoint-metrics
get-rpc-usage
get-billing
```

Two concern endpoint logs, and one each concerns endpoint metrics, RPC usage and billing.